**`ToolError` and corrected calls**

`ToolError` lets a driver (your desktop-operating class) refuse a call in Claude's beta SDK computer toolset. Python code raises it and TypeScript code throws it. Claude reads its message and can follow up with a corrected call. Drivers need it because the SDK shouldn't be relied on to check input, and it puts no limit on `duration`, `repeat` or `scroll_amount`. Check the fields that your tool uses. The ceiling of 20 below is an example value that you would choose yourself.

```typescript
import { ToolError } from "@anthropic-ai/sdk/helpers/beta/toolsets";

function checkRepeat(repeat: number): void {
  if (repeat > 20) {
    throw new ToolError(`repeat ${repeat} is above this driver's maximum of 20`);
  }
}
```